**Confirming that conversations were recorded turn by turn**

How a developer verifies trace formatting in `/claude-api hillclimb` (claude-api skill) depends on which report was built. Someone using the lite report from `build-report-lite.mjs` follows a link to a trace file and confirms that it holds a JSON list in which each entry is a `{role, content}` turn. Someone using the full viewer looks at one rendered transcript, where separate turn cards mean a pass and one undivided blob of text means a failure. This is the trace spot-check made each round.